**I'm new to these events and curious how the Tokyo one handled language. Was Code w/ Claude there in Japanese, in English, or some mix?**

It was a mix, weighted toward English. Sessions at Code w/ Claude 2026 Tokyo ran primarily in English, with some in Japanese, and the Japanese ones were marked on the agenda. For example, "How to integrate Claude into your daily life" by Yuta Hayashi of Determinant, Inc. and "The last mile is the spec" by Hitoshi Tsuyuki and Sumiki Hori of Tsukumo Labs Inc. were both labeled as presented in Japanese. Live simultaneous interpretation was available in both directions throughout the event. Office hours, which required signing up in advance, were held in English.